**Daily fundamental research on the buy side**

Generating ideas, ramping up on new companies and keeping up ongoing maintenance research are all part of day-to-day fundamental research. Buy-side portfolio managers and equity analysts do this work at hedge funds, at mutual funds and at registered investment advisers (RIAs). One plugin listing in the Claude marketplace says its product helps power these workflows across that whole range, and the product making the claim is the equity research platform Pinegap.